A developer in a Claude Team or Enterprise organization may find that one of the organization's plugins stays on while they work in Claude Code. This occurs in Claude Code sessions that sync the plugins from the member's account. The explanation is the plugin's availability in **Organization settings**: the organization chose the always-on value that members can't switch off, which is named **Required**.